Designing a LinkedIn Ads test around an audience, an offer, creative, Lead Gen Forms, bidding or measurement, with qualified-pipeline guardrails in place, is the purpose of one of the skills that Automations.app includes in its Claude marketplace plugin, LinkedIn Ads Optimizer – Automations.app. The skill for this test design is `linkedin-ads-experiments`.